**The Claude iOS app with Microsoft-only sign-in**

An employee who looks for a way to sign in other than "Continue with Microsoft" will not find one in the managed version of Claude for iPhone and iPad. Microsoft is the only option there, and other methods aren't offered. This behavior belongs to Claude for Intune, the app for Enterprise plan organizations using Microsoft Intune, which is separate from the standard Claude app.